**Q: I'm new to this. My understanding is that if two Managed Agents sessions use one memory store, they can draw on the same remembered information. Is that how it works?**

Yes, that is how it works. As the Code with Claude 2026 workshop "Agents that remember" defines it, a Managed Agents memory store is a persistent, filesystem-like store that an agent can read from and write to across sessions. Attaching the same store to two sessions gives them shared memory, so what the agent writes to the store during one session is there to be read in the other. Without a store, the workshop explains, sessions are isolated by design, and something told to the agent in one is gone in the next.